Students in law school clinics turn over every semester, and Anthropic's legal-clinic plugin has a procedure for the changeover. Active cases from the prior semester are archived, matters that the user flags as continuing are carried forward, and incoming students are prompted through the `/ramp` command. These three effects are what the plugin's customize skill, run as `/legal-clinic:customize`, says happens during a new semester rollover.